To teach Anthropic's AI Governance plugin (`ai-governance-legal`, in the claude-for-legal repository) a new position, a user can ask a skill to record it, change the file by hand, or go through setup again. Cues for when to do so come from the skills themselves, which point out any output that used a default worth tuning. The file that changes, and gets better with use instead of staying fixed, is the practice profile at `~/.claude/plugins/config/claude-for-legal/ai-governance-legal/CLAUDE.md`.